**Working with an organization's plugins from Python**

A single organization plugin is addressed at /v1/organizations/plugins/{plugin_id}: GET reads it, POST updates it, and DELETE removes it with a `DeletedPlugin` result. The collection path /v1/organizations/plugins takes POST for a new plugin and GET for a `SyncPageCursor[Plugin]` listing. Reads, updates and creations each produce a `Plugin`. These operations appear in the Anthropic Python SDK as `retrieve(plugin_id, **params)`, `update(plugin_id, **params)`, `delete(plugin_id)`, `create(**params)` and `list(**params)` on `client.organization.plugins`.

```python
existing = client.organization.plugins.retrieve(plugin_id)
updated = client.organization.plugins.update(plugin_id, **params)
```